**Q: I used the native installer for Claude Code. Should I rerun it now and then to stay current, and could an update change things in the middle of my session?**

Rerunning it isn't necessary, because native installations of Claude Code update automatically. Claude Code checks for updates on startup and periodically while it runs, then downloads and installs them in the background. A new version takes effect the next time you start Claude Code, not during the session that you have open.

You can control the pace. The release channel setting decides whether you receive updates immediately or on a delayed stable schedule, and you can also disable auto-updates entirely.